One in five US families don't speak English at home, a figure that Anthropic's customer case study cites in calling language barriers a critical need to address. Real-time translation and resources in families' native languages are the means by which Claude is seen as helping with those barriers. The education company that holds this view is ClassDojo.